**Why is there no `deployment_id` on a failed deployment run webhook?**

*My alert for failed runs reads `data["deployment_id"]` from the Claude API webhook. I assumed run events would name their parent deployment. Don't they?*

That field isn't listed for them. Deployment run events in the Claude API's beta webhooks identify the run itself through `deployment_run_id`, the ID of the deployment run that triggered the event. Their other data fields are `type`, `organization_id`, `workspace_id` and the deprecated `id`. This applies to all three run event types: `deployment_run.started`, `deployment_run.succeeded` and `deployment_run.failed`. The `deployment_id` field appears on the `deployment.*` events, such as `deployment.paused`. Change the Python alert to:

```python
data = payload["data"]
if data["type"] == "deployment_run.failed":
    print("run failed:", data["deployment_run_id"])
```